**Q: Besides closing the month, which follow-ups does tax-season-organizer offer, and is there a cap?**

Two others are listed as nearby in the tax-season-organizer skill of Anthropic's small-business plugin. The first is "cash forecast," handled by `cash-flow-snapshot`, which serves to confirm that the tax payment clears on its due date. The second is "who owes me money," handled by `invoice-chase`, for cases where collections need to cover the payment. These sit alongside `/close-month`, which the skill treats as the natural next step after the estimate or 1099 package is delivered.

There is a cap. Claude is told to offer at most three follow-ups and to skip any offer that the owner already declined during the session. An owner who turned down a cash forecast earlier should not be offered it again after the packet.